Keeping early agent mistakes in lower-risk settings was the effect of a long-standing rule at Curative that barred its provider-contracting agent from protected health information (PHI). CEO Fred Turner said the team learned its methods away from that data and only afterward carried them into "PHI land." Two safeguards apply now that some of the insurer's agents handle PHI: audit logging of agent activity, and back-end controls restricting what can enter a conversation. The agent kept away from PHI during that period was Gwen, built on Claude.